Customer-managed encryption keys (CMEK) is the Anthropic feature that places a key you control above the keys protecting your stored Claude data. It relies on envelope encryption, which has two layers. In the first layer, Anthropic encrypts the stored data using data keys. In the second, your key encrypts those data keys, an operation called wrapping. Whenever data has to be written or read, Anthropic sends a request to your key management service (KMS) asking it to wrap or unwrap the relevant data key.